**Q: I was hoping `/claude-api build-eval` would write up an evaluation strategy I could circulate to my team. Is that what comes out?**

No. The `/claude-api build-eval` command in the `claude-api` skill aims at a runnable eval for your Claude-powered app, not a document about evals. Runnable means you end up with input examples, a way to run the app on each one, and a way to grade each output.

Two standards apply to the result. You have to trust it, which is why the workflow stops for your approval of the inputs and of the grading method. It also has to be solid enough that it could be used to make deploy decisions, such as whether a rewritten prompt should ship.